Months after launch, a subtitle-translation service on the Claude API still runs the same model and settings. Its developer has applied every latency change on her list and wonders whether Claude Platform has added anything since.

Two places are worth scanning: the release notes, limited to entries dated since her current model was released, and the features overview. A feature, model or setting counts as a latency candidate if it could mean fewer calls, a shorter time to first token (TTFT), fewer output tokens, faster output, or less time spent outside the model. For each find, she reads its own page and classifies it as a request or display setting, a loop or output change, or a tradeoff that exchanges dollars, capability or answers for seconds. It then goes through her eval before adoption. She also records which pages and dates she covered.